**Same tool request, different Claude model, 400 error**

A comparison run that sends one function calling request to several Claude models through an OpenAI SDK can fail on only part of the list. Forced tool calls are a possible reason: in the OpenAI SDK compatibility layer, some models answer with a 400 error when the request demands a tool call through `"required"` or by naming a specific function. The correction is to set `tool_choice` to `"auto"`.